**Q: My understanding is that the meeting skill in Notion Memory produces two documents, one for us and one for the other side. Correct?**

Correct. The skill is notion-meeting-intelligence, which is included in the Notion Memory plugin on the Claude marketplace, and the plugin's listing says it creates both an internal pre-read and an external agenda. Both documents are saved to Notion. To prepare these meeting materials, the skill gathers context from Notion and enriches that context with Claude research, so the pre-read and the agenda draw on two inputs. The listing presents the skill as a way to help you arrive at the meeting prepared.